When a legal organization considers rolling out Claude Cowork, Anthropic expects its IT team and its general counsel (GC) to raise questions. Practical answers to those rollout questions, and on security and data privacy, are among the things Anthropic says viewers will learn from one of its on-demand webinars. That session is called "Claude for Legal teams".